Automatic model fallback is a Claude Code behavior on Fable models, Opus 5.5, Sonnet 5.5 and Opus 5. It moves the session to the fallback model of the flagged category, but only when that category has a fallback model. Claude Code puts a notice in the transcript when this happens, and the `/model` command shows the change as well.